**From Claude's request to the application's answer, with no waiting**

Listing the packages in a repository needs no background work: the answer is available as soon as it's asked for. A Python application on the Claude Messages API might declare that tool like this:

```python
{
    "name": "list_packages",
    "description": "List the packages in the repository.",
    "input_schema": {"type": "object", "properties": {}},
}
```

When Claude calls it, the application has two formats to deal with. The incoming call is read from a `tool_use` block, and the outgoing package list is formatted as a `tool_result` block. Any call that finishes right away follows this pattern.